"The operation does not exist" is roughly what the AWS client reports to a developer whose museum audio-guide generator runs on Lambda. The function was only trying to obtain a signed identity token so that it could sign in to the Claude API.

That token comes from AWS STS `GetWebIdentityToken`, the call behind the recommended AWS path for Workload Identity Federation, which exchanges an AWS-signed OIDC token for Claude API access. The call is available only on regional STS endpoints, so there are two things to check.

First, pin the STS client to a region, for example `us-east-1`. In Python with boto3, that takes one argument:

```python
import boto3

sts = boto3.client("sts", region_name="us-east-1")
```

Second, make sure that the AWS SDK version used by the function includes the `GetWebIdentityToken` API at all.